Members of a woodworking forum have to pass a "prove you are human" check before they can see certain pages. The forum's administrator wonders whether the robots that gather web content for Claude will try to defeat that check, and whether he needs a tougher one.

Anthropic's bots, ClaudeBot, Claude-User and Claude-SearchBot, respect anti-circumvention technologies. CAPTCHAs, the challenges that separate people from automated visitors, are one example: Anthropic will not attempt to bypass them on the sites it crawls. He has no need to harden the challenge on Anthropic's account.

If his actual goal is to opt out of Anthropic's crawling, that requires editing robots.txt, the crawler-rules file in the site's top-level directory. This rule blocks ClaudeBot, the bot collecting possible training content, from the entire site:

```
User-agent: ClaudeBot
Disallow: /
```